`blockBinding`, `prefixMismatchBehavior` and `inputTransformations` are how the Claude Java and PHP SDKs spell three beta fields for preserved thinking. In Python they read `block_binding`, `prefix_mismatch_behavior` and `input_transformations`. The C# and Go SDKs capitalize the first letter: `BlockBinding`, `PrefixMismatchBehavior` and `InputTransformations`. The first holds the second, which sets the reaction to a thinking block that fails the prefix check against its conversation. The third is the response array that lists dropped blocks.